Over-explaining is one specific form of wordiness that extra prompt instructions can prevent in Claude Opus 4.8. How those instructions are framed matters: demonstrating an appropriately concise reply tends to be more effective than showing bad examples or telling the model what to avoid. For a general reduction in length, where a product relies on a certain style or verbosity, a prompt can say: "Provide concise, focused responses. Skip non-essential context, and keep examples minimal."